Guests post thousands of short well-wishes on a wedding-website builder, and its developer wants each one checked cheaply and returned as data the server can use. Anthropic's `moderate_message_with_definitions` example shows the Claude API call in Python. It chooses a Haiku model, `claude-haiku-4-5-20251001`, for lower costs, and sets `max_tokens` to 200.

```python
import json

response = client.messages.create(
    model="claude-haiku-4-5-20251001",
    max_tokens=200,
    messages=[{"role": "user", "content": assessment_prompt}],
)

text_block = next(block for block in response.content if block.type == "text")
assessment = json.loads(text_block.text)
```

Here `client` is the Python SDK client. `assessment_prompt` holds the guest's message, the unsafe categories with their definitions and an instruction to answer with only a JSON object, and it is sent as a single user message. The `next(...)` line picks the first block of type `"text"` from `response.content`, and `json.loads` converts its text into a dictionary.